**Do I pass my span to the Anthropic client so it becomes the parent?**

*I'm new to distributed tracing. I expected some argument on the Claude call where I hand over my span object. How does the link get made in PHP?*

Nothing is handed over as an argument. The link comes from timing: make the Anthropic PHP SDK call while one of your own OpenTelemetry spans is active. A span is a timed unit of work in a trace, and `$span->activate()` makes yours the current one.

A call made in that window produces three nested levels:

1. Your application span, on the outside.
2. The SDK span, contained in yours.
3. The API span, contained in the SDK span.

That nesting is what connects Claude API spans to your application's trace. When the work is done, detach the scope that `activate()` returned and end your span.